`client.userProfiles.create` is the TypeScript SDK method for creating a user profile, the record that registers an end customer on the Claude API. Python spells it `client.user_profiles.create(...)`. The returned profile has an `id`, and that value is the user profile ID to send with the customer's requests. In Python, where `client` is the SDK client:

```python
profile = client.user_profiles.create(
    name="Example Corp",
    access_type="passthrough",
    external_user_details={"reference_id": "cust-123"},
)
```

Creation isn't idempotent, so save `profile.id` on your customer record.